**Q: Our Claude for Teachers application was approved and I can open the new organization, but I don't see seats or the free plan. Did I miss a step?**

You most likely still need to verify your email domain. In a Claude for Teachers school or district organization, add your district's email domain, publish the DNS TXT record shown on the page, and click Verify. Seats then open, and the free Claude for Teachers plan applies automatically. This step is separate from the earlier check in which Anthropic's partner Goodstack confirms your school or district affiliation. You need access to your domain's DNS records to complete it.